**The interactive_message_actions webhook case in a Zoom chatbot**

`interactive_message_actions` is the Zoom Chatbot API webhook event triggered when a button is clicked. In the pattern given by build-zoom-team-chat-app, a skill of the partner-built Zoom plugin in Anthropic's knowledge-work-plugins repository, the handler's case for this event reads `actionItem`, `toJid` and `accountId` from the payload. It then checks `actionItem.value`, for example against `'approve'`, and replies by calling `sendChatbotMessage` with a body containing a component of type `message`.

```javascript
// Webhook handler
case 'interactive_message_actions': {
  const { actionItem, toJid, accountId } = payload;
  
  if (actionItem.value === 'approve') {
    await sendChatbotMessage(toJid, accountId, {
      body: [{ type: 'message', text: '✅ Approved!' }]
    });
  }
}
```